Adspirer, a Claude marketplace plugin for cross-platform ad management, includes Meta Ads and TikTok Ads among its four platforms. On Meta Ads it supports image campaigns and carousel campaigns, along with audience management. Its TikTok Ads coverage includes in-feed campaigns and asset validation. Google Ads and LinkedIn Ads are the plugin's remaining two platforms.